The first two parts of Enterprise Frontier Safeguards setup on Claude Platform on AWS are adding your buckets and keys and enabling the beta feature for a workspace. Permission to set up storage covers only some of what these parts require. Your IAM principal also needs three actions with key in the name (`RegisterKey`, `ListKeys`, `GetKey`), four with workspace in the name (`CreateWorkspace`, `ListWorkspaces`, `GetWorkspace`, `UpdateWorkspace`), and `AssumeConsole`.